**Permitting MCP tools one name at a time**

When Claude should see only a hand-picked subset of what an MCP server offers, the Go request disables tools as the baseline and then lists each exception as enabled. Every additional permitted tool gets its own map entry under its name. This pairing of `DefaultConfig` and `Configs` on the toolset is called allowlist mode, part of the Claude API's MCP connector, a beta used through `client.Beta.Messages.New`.

```go
DefaultConfig: anthropic.BetaMCPToolDefaultConfigParam{
    Enabled: anthropic.Bool(false), // baseline: off
},
Configs: map[string]anthropic.BetaMCPToolConfigParam{
    "search_tickets": {Enabled: anthropic.Bool(true)}, // permitted
},
```